**Hi! I'm still learning HTTP APIs, and I'm confused that reading, changing and removing a vault in Claude Managed Agents all seem to share one address. How does the API tell them apart?**

By the HTTP method. A vault stores credentials that Anthropic manages for you, and in the Managed Agents API (beta) a single vault lives at `/v1/vaults/{vault_id}`. That address accepts three methods, each mapped to its own operation:

```
GET    /v1/vaults/{vault_id}    GetVault
POST   /v1/vaults/{vault_id}    UpdateVault
DELETE /v1/vaults/{vault_id}    DeleteVault
```

`GET` returns the vault's details, `POST` updates the vault, and `DELETE` deletes it. Watch the `POST`: with an ID in the path it updates an existing vault, while `POST /v1/vaults` without an ID creates a new one. These calls need `anthropic-beta: managed-agents-2026-04-01` when sent without an SDK.